**Decision guide: allowing browser sign-in in place of the Entra broker for Claude Code**

This guide is for Enterprise Admin Console admins whose in-app Workforce Identity or Entra ID sign-in (where Claude Code signs developers in to the cloud provider) has the sign-in flow `broker`. Claude Code in the terminal can't use the OS identity broker, so the choice is the switch **Allow Claude Code to sign in with the browser instead of the Entra broker**.

**Switch off.** Even on Claude Code versions that have your in-app sign-in, developers' own credentials sign model requests. As long as **Credential kind** keeps its value, no other console setting lets those credentials do so. Your OpenTelemetry collector gets no token, and the `enduser.id` value sent to it holds the email address of the developer's Claude account.

**Switch on.** Developers with Claude Code 2.1.345 or later move to in-app sign-in, so tell them first. Three things follow:

- Their own cloud credentials no longer sign model requests: a `gcloud` login or key file for Google Cloud, and an `az login`, or a Microsoft Foundry key or service principal in the shell, for Microsoft Foundry.
- Unless **End-user attribution** is off, `enduser.id` holds the name from the in-app sign-in when its token names the developer, and the Claude account's email address otherwise. The value is set at start, so after a first `/login` the name shows from the next start.
- If **Collector authentication** is **Reuse the inference credential**, Claude Code sends the developer's Google Cloud or Azure access token to your collector.

**If your flow isn't `broker`.** Developers signed in to your organization get the in-app sign-in changes with the first Claude Code version that has your in-app sign-in, so warn them ahead of that version.